Version two of a film festival's submissions helper does more than browse. It still collects screening details from directors' websites, but now it also edits a program file and calls the festival's own `save_screening` tool. The token forecast, copied from version one, keeps coming in low.

The forecast covers only the browser use tool. Declaring `browser_toolset_20260801` with its default members adds about 6,600 input tokens, which pay for that toolset's member definitions and the tool use system prompt. The computer use tool, the bash tool, the text editor tool and any tools you define yourself have token costs of their own when used alongside it.

The festival's developer should give the text editor tool and `save_screening` separate lines in the budget. The token counting endpoint estimates the combined request in advance, and the response's `usage` reports its exact count.